Priya, a platform architect at a logistics company, wants evidence that her team is not alone in struggling with tool calls that run for hours and sometimes vanish without a reply. SEP-1686 (Tasks), a Model Context Protocol (MCP) proposal created 2025-10-20, gives her that evidence. It collected use cases that Amazon had seen internally and with external customers, including code migration, test execution, deep research and multi-agent systems. From them it concluded that a mechanism for actively tracking tool calls and deferring their results is a real requirement for these kinds of production MCP deployments.

Its answer was the task: a durable state machine wrapping a request, queried by a task ID. SEP-1686 is preserved as a historical record of the experimental tasks feature in the `2025-11-25` specification. The draft specification moves tasks into the `io.modelcontextprotocol/tasks` extension (SEP-2663), so Priya should check the current specification before building.